A music teacher remembers a particular resource from a free national curriculum library, yet she cannot get to it through Claude even though the library is connected. She suspects she has set something up wrongly.

There may be nothing wrong with her setup. The listing for the Oak National Academy connector in the Claude marketplace says that a small amount of Oak's content is not available through this Claude connector due to copyright and licensing restrictions. The resource she recalls could be part of that small amount. The listing also notes that Claude will not always draw on Oak's content.

The practical route is to go to Oak directly. The listing points users to thenational.academy to explore Oak National Academy's full library, so she can search for the resource there.